Lucía's internal dashboard has a detail screen for each account that her game studio's tooling uses in its Anthropic organization. The screen must load one record and save edits, and her first hand-rolled attempt guessed at the HTTP verb for saving.

The Anthropic Go SDK removes the guess. In the beta service `client.Beta.Organization.ServiceAccounts`, `Get` calls GET /v1/organizations/service_accounts/{service_account_id}, and `Update` calls POST on that same path. Each takes the context, the service account ID as a string, and its own params struct:

```go
var query anthropic.BetaOrganizationServiceAccountGetParams
current, err := client.Beta.Organization.ServiceAccounts.Get(ctx, serviceAccountID, query)

var params anthropic.BetaOrganizationServiceAccountUpdateParams // fill in
updated, err := client.Beta.Organization.ServiceAccounts.Update(ctx, serviceAccountID, params)
```

Both `current` and `updated` are `*anthropic.BetaServiceAccount` values, so the screen can redraw from either one. `client` is the SDK client and `ctx` is a `context.Context`.